**What's the claimed payoff of the Coralogix plugin for Claude?**

The Coralogix plugin's listing in the Claude marketplace states the benefit in one sentence: "Spend less time jumping between tools and more time understanding what your telemetry is telling you." Telemetry here refers to a team's observability data in Coralogix, namely its logs, metrics and traces. The listing pairs that claim with a description of what the plugin lets Claude do through natural language: run queries, inspect incidents and alert details, and ground answers in the team's data. The sentence is the listing's own description of the benefit, and the listing attaches no measurement of time saved to it.